An empty network log for a tab that was already open does not prove that the tab was idle. In the Claude API's browser use tool, where your application runs the browser, console and network entries begin at the point when your browser automation attached to that tab, and earlier activity is missing from them. This boundary applies to both of the optional log-reading members, which are disabled by default: `read_network`, which lists network requests, and `read_console`, which lists log, warning, and error entries.